**We authenticate Claude Code with Workload Identity Federation. Can we just manage policy from the claude.ai admin console?**

Use endpoint-managed settings for that setup. The admin console produces server-managed settings, which Claude Code downloads from Anthropic's servers for Team and Enterprise organizations, and that settings fetch doesn't use federation credentials. With federation, deliver your policy to the devices instead, through an MDM configuration profile, a Windows registry policy, or a managed settings file such as `managed-settings.json`. The federation variables themselves, such as `ANTHROPIC_FEDERATION_RULE_ID` and `ANTHROPIC_IDENTITY_TOKEN`, are a separate matter: set them in the shell or service that launches Claude Code, and keep them out of both server-managed and endpoint-managed `env` blocks.